**Custom output styles in Claude Code: file format and name**

A custom output style in Claude Code is a Markdown file with two parts. Frontmatter at the top holds the metadata, and the text below it contains the instructions for Claude about role, tone, and response format. The style takes its name from the file name unless the frontmatter sets `name`. You can write the file yourself, or let the VS Code extension create it from the **Output styles** menu, which requires Claude Code v2.1.261 or later.